**Q: An older project of ours starts Claude's reply with a single open curly brace. What was that supposed to accomplish?**

That technique is prefilling, which means supplying the start of Claude's response yourself. As described in the evaluation output of the Claude Cookbook's Retrieval Augmented Generation guide (July 2, 2024), prefilling with `{` makes Claude skip the preamble, the introductory text before the data, and output JSON directly. The result is a more concise response that is easier for programs to parse.

That description was written for Claude 3-era models; the guide's recorded run used Claude 3 Haiku and Claude 3.5 Sonnet. Confirm that it applies before relying on it with a different model.